**Budget question: when one Claude model refuses and a second model handles the retry, don't I pay to cache the whole conversation again?**

You don't if the retry uses fallback credit, a beta feature of Claude Platform (beta header `fallback-credit-2026-07-01`). A refusal can come with a credit token. Send that token on your retry to the other model, and the retry is billed at cache read prices, so caching the conversation isn't charged twice. The discount depends on the token: a retry sent without it goes through at the normal price. For your estimate, don't assume one flat rate. Cache read pricing differs by model, so no single figure covers every case.